Larger models and higher effort levels are classed as paid levers, latency changes that add cost, in the measured search for a Claude API workload. They differ from other paid levers in one respect: their cost per task is known only once they have run. For that reason the sweep over model, effort and thinking gives them the quick first pass, a run over a subset of the eval's tasks, and judges them on the cost measured in that pass.